**What does Claude Code do when a subagent's reply gets cut off halfway?**

If the subagent's interrupted response has text in it and no tool calls, Claude Code prompts that subagent to carry on. It works the same way whether you are in an interactive session or a non-interactive one. The notice "The response above may be incomplete", which Claude Code appends when a streaming request fails partway through a response, becomes the subagent's final message only after those continuations have run out. On versions before v2.1.257, a subagent showed the notice on its first cut-off, so an older install will surface it sooner.